A person who uses chat on Monday and switches experiences on Thursday can be included in two weekly counts from the Claude Enterprise Analytics API, and monthly windows behave the same way. Overlap can happen within one day too: voice mode activity may remain under chat or Cowork, and the day of starting or of being turned off can divide activity in a way that is not guaranteed. The other count involved is Chat and Cowork unified, which brings Cowork's features into claude.ai chat.